**Migration note: moving meeting transcripts from plain text to custom content**

*Context.* Our assistant calls `claude-opus-5-6` through the Claude API's Python SDK and answers questions with citations, the feature that returns the passages behind each claim. Until now we sent transcripts as plain text documents.

*Reason for the change.* The API chunks plain text and PDF documents into sentences automatically, and we want a speaker's whole turn to be the cited unit. Custom content documents are the type suited to transcripts, lists, special formatting and more granular citations.

*New request.* The transcript's `source` now has `"type": "content"` and a `content` list with one text block per turn. The policy handbook is a PDF that every request consults, so we upload it once with the Files API and pass its `file_id` each time. The `file_id` is the `id` that the upload returns.

```python
response = client.messages.create(
    model="claude-opus-5-6",
    max_tokens=1024,
    messages=[
        {
            "role": "user",
            "content": [
                {
                    "type": "document",
                    "source": {"type": "file", "file_id": file_id},
                    "title": "Policy handbook",
                    "citations": {"enabled": True},
                },
                {
                    "type": "document",
                    "source": {
                        "type": "content",
                        "content": [{"type": "text", "text": turn} for turn in turns],
                    },
                    "title": "Planning meeting",
                    "context": "Weekly meeting of the operations group",
                    "citations": {"enabled": True},
                },
                {"type": "text", "text": "Did the plan follow the travel policy?"},
            ],
        }
    ],
)
```

Both documents sit in the user message's `content`, together with the text block that asks the question. The `context` string describes a document and is not cited from.

*Effect on our renderer.* The citation type follows the document type, and one response can contain several types. Handbook citations are `page_location`, and transcript citations change from `char_location`, the plain text type, to `content_block_location`. The renderer must branch on `type` for each citation.